**The baseline in Agent Skill evaluation**

The baseline is a measurement of how Claude performs on the evaluation scenarios without the Agent Skill. In evaluation-driven development it serves as the reference point for every later round. The author writes minimal instructions, only enough to address the identified gaps and pass the evaluations. Each iteration then runs the evaluations, compares the results with the baseline, and refines the Skill.